Does a Go program need the beta namespace for a given Claude API tool? For running code on the server, it doesn't: the regular, non-beta messages call is the right one. For the advisor tool, it does. In Anthropic Go SDK terms, the first case is `CodeExecutionTool20260521Param` sent with `client.Messages.New`, and the second is `BetaAdvisorTool20260301Param` sent with `client.Beta.Messages.New`.

```go
// non-beta path: client.Messages.New      with CodeExecutionTool20260521Param
// beta path:     client.Beta.Messages.New with BetaAdvisorTool20260301Param
```